**`$ARGUMENTS` in Claude Code custom slash commands**

`$ARGUMENTS` is a placeholder that a Claude Code custom slash command can reference. A custom command is a `.md` file in `.claude/commands`, and when it runs, `$ARGUMENTS` is replaced with whatever arguments were passed to the command. A prompt for merging Git worktrees can use it for both a name and a path:

```text
Merge the $ARGUMENTS worktree in .trees/$ARGUMENTS
```

If the argument passed is `feature_a`, the path becomes `.trees/feature_a`.